The `model` field in a request to Claude in Amazon Bedrock, the Messages API on the `bedrock-mantle` endpoint, always holds an ID with the provider prefix `anthropic.` at the front. Claude Sonnet 5 is written `anthropic.claude-sonnet-5`, and Claude Haiku 4.5 is written `anthropic.claude-haiku-4-5`. No Claude model on this endpoint is exempt from the prefix. A request body for Claude Sonnet 5 looks like this:

```json
{
  "model": "anthropic.claude-sonnet-5",
  "max_tokens": 1024,
  "messages": [
    {"role": "user", "content": "Hello, Claude"}
  ]
}
```